**Q: I've run privacy programs for years, and I figured the DataGrail plugin for Claude only deals with requests and consent, with nothing for assessments or risk. True?**

No, its Claude marketplace listing names tools for those areas as well. For assessments, the DataGrail plugin has `search_assessment_templates`, `search_assessments` and `get_assessment_context`. Inventory, risk and processing activities are covered by `search_inventory`, `search_risks` and `search_processing_activities`, and there is also a tool named `add_system`. Separately, the plugin includes `submit_product_feedback`. These eight tools sit alongside the integration, cookie, consent, privacy request and ticket tools, for a total of 24 on the listing.